**Making a CA bundle or other file available to the MCP Gateway on Kubernetes**

Sometimes the MCP Gateway's configuration points at a file, such as the CA bundle named in `upstream.tls.ca_file`, and that file has to be mounted for the gateway. In MCP Tunnels, Anthropic's private beta feature for connecting Claude to MCP servers on a private network, the Helm chart has a pair of values for this purpose. Use `gateway.extraVolumes` together with `gateway.extraVolumeMounts` in the values file to mount any extra files the config references.